**Same bad URL, two different outcomes. Is that a bug?**

Check which thread hit it. In a Claude Managed Agents (beta) session with async tools, an error about an image, a document, a URL, or a file that the Messages API can't accept has a different effect depending on the thread type.

On the primary thread, the error is a stop: the turn halts, and after most stops the agent's scripts stay open. On a subagent's thread, it isn't a stop. There, the `exhausted` error (a `session.error` event whose `retry_status` has the type `exhausted`) makes the server end that thread's scripts and close their calls. You'll recognize a closed call by its result event, which has `is_error` set to `true`.